Caleb Kruse, Chief of Staff at Midjourney, called Claude "an incredible virtual collaborator" in Anthropic's September 10, 2024 Claude Enterprise announcement. Kruse said that Midjourney uses Claude for everything from summarizing research papers, to doing Q&A with user feedback notes, to iterating on its moderation policies. Kruse added that Midjourney was excited to keep working alongside Claude as it grows and explores new domains.